**Decision guide: Slack binding or Slack access scope?**

The Claude Compliance API feed at `GET /v1/compliance/activities` records two different relationships between a Claude Code agent and Slack. A *binding* assigns the agent to a channel or workspace as its dedicated agent. An *access scope* gives the agent access to an additional channel beyond the one it is assigned to. The question being asked determines which activity type to read.

**"Which agent was made the dedicated agent here?"** Read `ccr_agent_slack_binding_created`. It carries `agent_id`, `slack_channel_id` (like "C01ABC...") and `slack_team_id`, the workspace (like "T01ABC...").

**"Where else was this agent allowed to read or write?"** Read `ccr_agent_slack_access_scope_created`. It identifies the agent with `agent_id` (like "cagt_01HX...") and the location with `slack_channel_id` and `slack_team_id`.

**"Could the agent post there, or only read?"** The same access scope activity has a `can_write` boolean. True means the grant includes permission to post messages in addition to reading the channel.

**"Was the extra access taken away?"** Read `ccr_agent_slack_access_scope_deleted`, which records the revocation of an agent's access to an additional channel. It has `agent_id`, `slack_channel_id` and `slack_team_id`.

**"Does the record concern one channel or all of them?"** Check whether `slack_channel_id` is empty. In all three activities an empty value means the entire workspace: a workspace-wide assignment for a binding, a workspace-wide grant for a created scope, and a revoked grant that had covered the workspace for a deleted scope. Filtering records by one channel ID alone will miss these workspace-wide entries.